**Our team gave up sharing long videos with Claude in Slack, and we've also seen it follow channel notes we had deleted. Has either gotten better?**

Both were improved for Claude Tag in Slack with Claude Code 2.1.359 (January 5, 2027). Claude can usually download much bigger files, such as long videos, instead of asking you to share a smaller version, so those uploads are worth trying again.

For stale notes, the change applies to ongoing Slack threads. When a channel's memory changes, Claude is often told to reread it, which makes it less likely to follow outdated or removed notes. That nudge sometimes comes after a delay and doesn't happen every time, so an edit may not take effect in a thread immediately.